A QA engineer, Beatriz, keeps a shell script of commands for her daily testing. She added a line meant to open pull request 1234 in its own checkout with Claude Code, writing the number with a bare hash sign after the flag. The number never reached Claude Code.

The cause is the shell. It can treat `#` as the start of a comment and drop the text that follows. Claude Code's `--worktree` flag does accept a pull request or merge request number prefixed with `#`, but the argument has to be quoted:

```bash
claude --worktree "#1234"
```

With the quotes in place, Claude Code receives the reference, fetches the head commit of that pull request from `origin`, and creates a git worktree, a separate working directory, at `.claude/worktrees/pr-1234`. Beatriz quotes the argument the same way when she types the command by hand.